325 additional input tokens is the per-request figure to plan for when Claude Mythos Preview, Claude 4.7 or any later model is given the ability to ask for shell commands. The number does not include the tool use system prompt, which varies by model and is charged as soon as any tool is present. Those 325 tokens pay for the definition of the Claude API's bash tool.